Token counting for Claude API ramp limits keeps input and output in separate tallies. A ramp limit is the cap on how fast an organization's token usage on a model can grow. The input tally follows the rule of cache-aware ITPM (input tokens per minute), the rate limit that ignores cache reads. Uncached input tokens count, tokens written to the prompt cache count, and tokens read from the cache do not.